**Q: We're comparing models for an agent project, and a colleague told me Block tested several and only one Claude model hit a perfect score reliably. Is that true?**

Yes. On Block's own benchmark tests, Claude 3.5 Sonnet became the only model to consistently achieve 100% success, according to Anthropic's case study on Block. After its benchmarking, Block found that Claude had consistently outperformed other models in codename goose, its open source AI agent, up to the time of that case study. Bradley Axen, Block's Principal Data and Machine Learning Engineer, scoped the claim this way: "For the tasks we care about measuring specifically, the Claude family has performed the best." The result reflects the tasks Block chose to measure.